`TokenSource` is the Go SDK's token provider option for Claude Models on Google Cloud (Anthropic managed). It accepts an `oauth2.TokenSource`, and the Go client caches the resulting token until the token expires. In the other SDKs, the provider is asked for a token on every request and caching is the developer's task. Go also has one option fewer: there is no way to pass a Google credentials object.